A chief technology officer has to justify a new line in the tooling budget. The finance lead asks two blunt questions: will an automated reviewer get software out the door sooner, and how long before anyone sees the difference?

Anthropic's customer case study on cubic, an AI-powered code review platform that uses Claude, offers a number for each. It reported that teams shipped code 28% faster after two weeks of using cubic, and that they did so while maintaining high quality standards. It also reported first reviews completing in minutes instead of hours.

When quoting the result, the CTO should keep its conditions attached. The 28% is a reported outcome for teams using cubic, it was stated for the two-week mark, and it refers to shipping code. The separate 60x figure in the case study refers to the feedback cycle.